**I opened Claude for Outlook with my account on a machine someone else used before, and it's offering "Delete and continue" or "Use another account". What does each do?**

That choice appears when a different Claude account opens Claude for Outlook and the previous account left conversations or writing style data behind. "Delete and continue" deletes the previous account's Claude for Outlook data, and it cannot be recovered afterwards. "Use another account" signs you out and deletes nothing.

Although the deletion targets the previous account, it can affect you as well. All users of the storage share the Writing style and Instructions fields, so "Delete and continue" can change those fields for the signed-in user too.